How should the work be divided when software has to plan a research job and then carry it out? A graduate student in computer science is asking this for a seminar paper, and he needs a real example in which planning and doing are handled by separate parts.

The agentic research assistant described in the Code with Claude session "Making agentic workflows trustworthy and verifiable with a custom DSL" is such an example. Its design has three parts. One component outputs a plan, written in a custom programming language that is Turing-incomplete, meaning the language cannot express every possible computation. A second component interprets that plan. The concrete tasks are then executed by what the session's description calls a "quiver of models," that is, a set of several models. The student can cite it as a case where writing the plan, interpreting it and executing the tasks are separate jobs.